**`v1alpha1` and `v1beta1` listed together on GKE 1.37.2-gke.1325000**

`v1alpha1` beside `v1beta1` in `kubectl api-versions | grep agents.x-k8s.io` means that the stored versions need fixing, on a cluster that reached 1.37.2-gke.1325000 before the self-hosted Claude Managed Agents move finished. The fix could make every object of a type unreadable. Ask Google Cloud support first, unless step 4 of the move (storing every object as `v1beta1`) patched every object on 1.36.3-gke.1767000 or a later 1.36 version. Then run step 5, shown below, list the versions until only `v1beta1` appears, and follow that result's fix.

```bash
kubectl patch crd sandboxes.agents.x-k8s.io --subresource=status \
  --type=merge -p '{"status":{"storedVersions":["v1beta1"]}}'
kubectl patch crd sandboxclaims.extensions.agents.x-k8s.io --subresource=status \
  --type=merge -p '{"status":{"storedVersions":["v1beta1"]}}'
kubectl patch crd sandboxtemplates.extensions.agents.x-k8s.io --subresource=status \
  --type=merge -p '{"status":{"storedVersions":["v1beta1"]}}'
kubectl patch crd sandboxwarmpools.extensions.agents.x-k8s.io --subresource=status \
  --type=merge -p '{"status":{"storedVersions":["v1beta1"]}}'
```